`sk-ant-oat01-...` is the prefix of the short-lived Anthropic token that a Workload Identity Federation exchange returns from `POST /v1/oauth/token` on Claude Platform. The token arrives in the `access_token` string of a standard OAuth 2.0 token response (RFC 6749 §5.1). Beside it, `token_type` is always `Bearer`, and `expires_in` is an integer counting the seconds until the token expires. The workload presents the token in the `Authorization` header.

```
Authorization: Bearer sk-ant-oat01-...
```